The Cube MCP server is the link between Claude and Cube in the Cube Software listing of the Claude marketplace. MCP stands for Model Context Protocol. According to the listing, Claude works directly on the customer's governed Cube data. The stated result is that every answer and every change uses the same definitions, models and numbers that the finance team already trusts.